A desktop technician has a shelf of laptops handed back by departing contractors. He ran the Claude cleanup script on them a month ago and considers them ready to reissue. Several once had Claude Desktop installed from an .exe that was later removed.

Those machines need another pass. Claude Desktop v20.10192.0 (2026-12-29) changed `Remove-ClaudeUserData.ps1`, the script for returned Windows devices in third-party (3P) deployments. The new version also deleted third-party data where an earlier .exe install had been removed, and data that Claude Setup had put aside. Administrators needed to get the new script and run it again on devices that had such an install. The technician should replace his saved copy of `Remove-ClaudeUserData.ps1` first, then rerun it on each laptop with an .exe history.